**The Microsoft 365 plugin for Claude: what it reaches and which tools it provides**

The Claude marketplace carries a Microsoft 365 listing at claude.com/marketplace/plugins/microsoft-365. The plugin described there lets a user access four Microsoft services directly in Claude: SharePoint, OneDrive, Outlook, and Teams.

The listing describes three kinds of work. The first concerns documents, which a user can search and analyze across sites and libraries. The second concerns correspondence, where a user can review email threads and communications. The third draws on calendar and chat data, from which a user can extract insights.

Seven tools come with the Microsoft 365 plugin, each identified on the listing by name:

- `sharepoint_search`
- `sharepoint_folder_search`
- `outlook_email_search`
- `outlook_calendar_search`
- `find_meeting_availability`
- `chat_message_search`
- `read_resource`

The names follow a visible pattern. Five of the seven end in `_search`, and the two that do not are `find_meeting_availability` and `read_resource`. Two names begin with `sharepoint_` and two begin with `outlook_`. Neither OneDrive nor Teams appears in any tool name, although both are among the four services that the plugin gives access to in Claude. A reader learning the plugin should therefore keep two separate lists in mind: four services (SharePoint, OneDrive, Outlook, Teams) and seven tools.